Choosing how to deploy an MCP tunnel on Claude Platform depends on whether the goal is a local test or production. To try the research preview feature locally in the fewest steps, run Docker Compose and provision the credentials manually, as the quickstart does. For production, leave the quickstart setup and use the dedicated Helm deployment guide or the dedicated Docker Compose deployment guide.